**Default value of `NUDGE_TURN`**

`NUDGE_TURN` defaults to 2 in the Python nudge pattern for the advisor tool, a beta Messages API feature that lets an executor model consult a stronger advisor model. It is a constant in your own code and names the assistant turn before which a reminder to call the advisor is injected.

```python
NUDGE_TURN = 2  # inject before this assistant turn if no advisor call yet
```

At 2, the executor has typically oriented itself on the task by the time the reminder arrives, yet it has not settled on an approach.